**Q: Dropping `max_tokens` to almost nothing didn't clear my "prompt is too long" error on the Claude API. Why not?**

That error concerns the input and nothing else. A 400 `invalid_request_error` with the message "prompt is too long" tells you that what you sent is already bigger than the model's context window, the total text a model can reference for one response. Every Claude model returns it in that situation, old and new alike. Since the input overflows the window before any output is considered, a lower `max_tokens` has nothing to fix. Shorten the input itself. To see how far over you are, run the messages through the token counting API, which estimates token usage before you send them to Claude.